**Q: I've got a file that I'd love to turn into a Zoom whiteboard without clicking around by hand. Does the API have anything for that?**

The Zoom Whiteboard API has import endpoints for this, split across its File and Import tags in the Whiteboard reference of the partner-built Zoom plugin for Claude:

```
POST /whiteboards/files
POST /whiteboards/import
GET  /whiteboards/import/{taskId}/status
GET  /whiteboards/{whiteboardId}/files/{fileId}
```

`POST /whiteboards/files` uploads a file for whiteboard import, and `POST /whiteboards/import` creates a new whiteboard by import. To see how an import is going, call `GET /whiteboards/import/{taskId}/status`, which gets the import status. The fourth endpoint, `GET /whiteboards/{whiteboardId}/files/{fileId}`, downloads an imported whiteboard file.